When the Privacy Legal plugin from the Claude marketplace is run for the first time, or when its CLAUDE.md file is absent or contains placeholders, the listing points to one component. That component learns how the user practices privacy and draws on the user's policy, Data Processing Agreement (DPA) template and a reference Privacy Impact Assessment (PIA) to write CLAUDE.md. It is called cold-start-interview.